**Comparison: what Claude does in Whiteboards, Sheets, and Data**

Anthropic announced Claude Whiteboards, Claude Sheets, and Claude Data together on November 10, 2026. All three work on web, desktop, and mobile, but they start from different inputs and produce different things.

| | Claude Whiteboards | Claude Sheets | Claude Data |
|---|---|---|---|
| Status at launch | Beta | Beta | Generally available |
| Starting point | A messy plan talked through out loud, or a team's notes | Often just a prompt | A company's metrics |
| What Claude can produce | A board with a timeline, owners, and dates | A spreadsheet with tabs, formulas, formatting, and drop-downs | Drafts of data stories or narrated videos |
| Example use | A retro meeting | A campaign tracker or hiring budget | A story drafted from metrics |

Whiteboards is a shared board for brainstorming with Claude in real time. During a retro meeting, for instance, Claude can group everyone's notes by theme and draft action items for each participant.

Sheets is a spreadsheet that Claude builds and edits with the user. Claude works in the cells and outlines each new edit so that changes can be tracked, and a sheet can be shared with a team.

In Claude Data, the stories and narrated videos that Claude helps draft are meant for the user to review before sharing. Design systems are supported there, which lets output match a team's look and feel. Claude Data needs a data connector, such as a warehouse or CRM.